**Q: The Compliance API says `sso_enabled` is true for us. So everyone is forced to use single sign-on?**

Not necessarily. In the response of the Claude Compliance API's `GET /v1/compliance/organizations/{organization_id}/settings`, `sso_enabled` only reports that single sign-on (SSO) is on. Whether it is required is covered by two other boolean settings, one per product:

- `sso_claude_ai_enforced`, the admin setting "Require SSO for Claude", is true when SSO is required for Claude on every verified domain.
- `sso_console_enforced`, the admin setting "Require SSO for Console", is true when SSO is required for the Claude Console on every verified domain.

Read all three entries. The first tells you SSO is on, and the other two tell you whether it is mandatory across your verified domains for each product.